**Model catalog: enabling Claude in a commercial AWS account**

The **Model catalog** in the Amazon Bedrock console is where an administrator enables Claude models for Claude Desktop on 3P in a commercial AWS account. Working in the chosen region, the administrator selects a Claude model, submits use case details if AWS asks, and then sends one request to each model, for example from the console's playground. That first request accepts the model's end user license agreement, and AWS enables the model for everyone in the account. End users don't need the AWS Marketplace permissions.